PR Review Toolkit (`pr-review-toolkit`) is released under the MIT license, as its README states. The plugin sits in Anthropic's `claude-plugins-official` repository on GitHub and bundles six agents for reviewing pull requests, which cover code comments, test coverage, error handling, type design, code quality and code simplification.